**Q: Prototyped Claude structured outputs in cURL, now porting to Python, and a coworker uses the `ant` CLI. Do we restructure the schema wrapper for each?**

No, the nesting is identical in all three. `output_config` holds `format`, and `format` holds two keys: `type`, set to `"json_schema"`, and `schema`, the JSON schema that Claude's response follows. That schema object carries `type`, `properties`, `required` and `additionalProperties`.

```json
"output_config": {
  "format": {
    "type": "json_schema",
    "schema": {
      "type": "object",
      "properties": {"plan_interest": {"type": "string"}},
      "required": ["plan_interest"],
      "additionalProperties": false
    }
  }
}
```

Only the syntax around it changes. The Python SDK takes it as a dict in the `output_config=` argument of `client.messages.create()`, with `False` capitalized, and `ant messages create` can take it as YAML.